Every Sunday, Luis pastes the same note into Claude before asking for his company's weekly digest: skip the social channel, lead with customer news, keep the layout dense. The engineering manager keeps that note in a text file, and it grows a little each week as he learns what he likes.

Claude offers a way to build on those preferences. As Luis discovers how he wants the newsletter formatted and which channels work best as sources, he gives Claude that feedback and asks it to create a custom Skill. His request could read:

```
The dense layout works well, and #product-updates and #leadership
are the most useful channels. Create a Skill for my weekly digest
based on this feedback.
```

The preferences he has tuned over several weeks of digests are what he feeds into that request.